A beverage company's developer builds a product-planning agent on Claude Managed Agents (beta). They have trimmed its tools, restricted its network, and moved its credentials into a vault. A colleague then proposes copying the company's secret recipe into the agent's working files, reasoning that everything is locked down.

The recipe should stay out. Managed Agents security settings reduce risk, but some risk remains, and data that must never leave the sandbox should not be placed there. The sandbox is where the agent's `bash` and file tools run.

One exit stays open even with tight networking: an agent can put data it is allowed to read into its own reply or into tool output. If the planning agent can read the recipe file, its contents can appear in an answer. The developer should supply only material that could acceptably show up in those places.